**Minimal Python example for getting Claude to make a spreadsheet with a Skill?**

*Just want one complete call I can adapt.*

Here is the pattern for the Anthropic Python SDK, as given in the Claude Cookbook Skills tutorial of October 14, 2025. It loads Anthropic's pre-built `xlsx` Skill on `claude-sonnet-4-6`:

```python
response = client.beta.messages.create(
    model="claude-sonnet-4-6",
    max_tokens=4096,
    container={
        "skills": [
            {"type": "anthropic", "skill_id": "xlsx", "version": "latest"}
        ]
    },
    tools=[{"type": "code_execution_20250825", "name": "code_execution"}],
    messages=[{"role": "user", "content": "Create an Excel file..."}],
    betas=["code-execution-2025-08-25", "files-api-2025-04-14", "skills-2025-10-02"]
)
```

Four parts make it a Skills request: the beta method, the `container` listing the skill, the code execution tool in `tools`, and the three `betas` values. Replace the message content with a description of the workbook you want.